**Q: If I approve how Anthropic's Small Business plugin codes my bills, that also gives it the go-ahead to pay them, doesn't it?**

A: No. According to the plugin's README, coding bills and paying bills are two separate approvals, so agreeing to the first does not authorize the second. This is part of what the README calls "Approval gates everywhere." It says that every skill pauses before taking action, and that nothing is sent, posted, paid or written to your systems without an explicit yes. Payroll follows the same pattern: the plugin stages it, and you press the button.